# Troubleshooting: Claude Desktop SSH sessions still start although `sshHostSandboxUnavailable` is `refuse`

**Symptom.** Claude Desktop is configured with `sshHostSandboxUnavailable` set to `refuse`, which should stop Code sessions on SSH hosts where the policy's sandbox can't start, yet sessions open.

**Find the sessions.** Look for `refuse_set` on the sandbox event in your collector. It identifies sessions that started under `refuse` and run without a confirmed sandbox.

**Causes to check**

1. *The device moved to an admin console organization.* A `refuse` from the device's profile, or from that profile's bootstrap server, then doesn't apply.
2. *The host's Claude Code managed settings replace your policy.* They do this unless they set `parentSettingsBehavior` to `"merge"`. Settings supplied by a policy helper replace it with or without `"merge"`. In these cases `refuse` applies only if settings on the host turn a sandbox on.
3. *Server-managed or gateway settings replace your policy.* This can happen on every host, including one with no managed settings and one whose managed settings set `"merge"`.
4. *A managed value loosens the sandbox.* Even under `"merge"`, values in the host's managed settings, the server-managed settings, or a gateway's `code` settings win over your policy's values. Look for `sandbox.enabled` or `sandbox.failIfUnavailable` set to `false`.

**A similar-looking case.** If the session opens with no card but every shell command that would run in the sandbox fails or is refused, the sandbox passed the check at start and broke afterwards. The host's administrator needs to repair the sandbox.